A graduate student on a Claude subscription plan is refactoring her simulation code the night before a deadline. She chose the quicker responses in Claude Code, knows that her credit balance is nearly gone, and fears the session will stop in the middle of a change.

It won't stop for that reason. On subscription plans, fast mode, the configuration that makes supported models faster at a higher cost per token, bills to usage credits only. If those credits run out mid-session, Claude Code retries each rejected fast mode request at standard speed and standard pricing, so she keeps working.

This differs from hitting the fast mode rate limit, which starts a cooldown and re-enables fast mode afterward. Running out of credits has no cooldown. In her interactive session, she sees "Fast mode disabled · Out of usage credits", fast mode turns off, and `/fast` turns it back on.